**Q: I gave three department heads access to smart reports in Claude Enterprise yesterday and none of them got an email. Did it fail?**

The missing email doesn't indicate a failure. People who are given delegated access to smart reports, which lets them run reports on assigned groups, departments, or cost centers without being admins, aren't notified when you add them. You'll need to tell them yourself, and it helps to include directions. They should click their name in the lower left corner in Claude, then go to **Analytics > Smart reports** (claude.ai/analytics/insights). If you want to confirm the setup, open **Manage access** and check that each person has a scope, because access isn't saved without one.